Opening a CSV export in a spreadsheet can drop the zeros from the front of an identifier, turning `00451` into `451` with no typing error by anyone. Padding every short key on assumption is ruled out; the claim is made only when the zero-padded partner is actually present in the other dataset. That test is rung 4 of the key normalization ladder, and the repair pads back to the source-of-truth width and states that width. The `data-consolidate` skill in Anthropic's Claude for Manufacturing plugin calls this very common artifact Class 3, leading-zero loss.